**Q: We built a dashboard during the Claude API OpenTelemetry beta that pulls token counts for compaction off the `anthropic.compaction` span. We're migrating off the beta now. Which span should those queries read?**

Point them at the `anthropic.model_request` spans that sit under each `anthropic.compaction` span. When you migrate from the Claude API OpenTelemetry beta, those child spans are the place to read a compaction's model and its token usage.

Go through your saved queries in your observability platform and find the ones that take either the model or the token usage from `anthropic.compaction`. Rewrite each so that it selects the `anthropic.model_request` spans beneath the compaction span and reads the values there.